**Why Claude answered a bot after access was restricted**

An admin who has required sign-in may still see Claude respond in Slack to a post made by a workflow, a bot, or an app. If that post contains `@Claude`, a reply remains possible. The reason lies in the reach of the Claude Tag access toggle on both Team and Enterprise plans: it governs only the messages that people send themselves, leaving automated posts outside its coverage.